Kenji's platform team already gets pull request comments from three directions: colleagues, a third-party review tool, and Claude's own reviews. Their main branch also moves quickly, so open pull requests go stale. He asks whether one helper can deal with all of it, and whether he can control when it steps in.

PR Steward, a beta agent in Anthropic's Claude Ship, acts on feedback from Code Review (Claude Ship's bug-finding agent), from other review tools, and from human reviewers. All three of Kenji's sources are covered. It also keeps pull requests up to date as the main branch changes.

There are two ways for it to begin. PR Steward can start on its own, or it can start only when a developer asks. Kenji can choose the second if he wants each developer to decide case by case.